Gareth looks after a fleet of Windows workstations and had been placing his organization's Claude Code managed settings under `C:\ProgramData\ClaudeCode`. Planning the next rollout, he needed to decide which folder his deployment script should target. Claude Code 2.0.58, released December 3, 2025, settled the question for Windows. From that version, managed settings preferred `C:\Program Files\ClaudeCode` if that folder exists. The release also warned that support for `C:\ProgramData\ClaudeCode` would be removed in a future version. Gareth's sensible move was to deploy to `C:\Program Files\ClaudeCode` and stop depending on the ProgramData location. He also had to keep in mind that on a machine where both folders existed, the Program Files one was preferred.